**A gateway that can only reach the outside through a proxy**

At a shipping firm, a network administrator hosts a Claude apps gateway on a machine whose traffic has a single way out: a forward proxy. She wants the proxy to receive destination names, and she does not want the gateway looking up addresses on its own.

Claude Code 2.1.277 added a setting for exactly this arrangement:

```bash
CLAUDE_GATEWAY_PROXY_IS_EGRESS_BOUNDARY=1
```

It is meant for Claude apps gateways whose only egress, meaning their only outbound path, is a forward proxy. With the value set to `1`, every outbound request hands the proxy the hostname instead of resolving it locally. The behavior covers all outbound requests, so she does not need to sort out which ones qualify. She sets it because her proxy is the gateway's sole exit.